**Vaults and credentials in Claude Managed Agents**

An agent that works for many people needs to call third-party services with each person's own tokens. Claude Managed Agents provides two authentication primitives for this purpose. A *credential* holds the authentication material for a third-party service, and a *vault* is the collection of credentials that belongs to one end user. You register a credential once, and from then on you refer to it by ID when a session is created.

Three chores disappear as a result. Your application doesn't have to operate a secret store of its own, it doesn't have to send tokens with each call, and it keeps a record of which end user the agent was acting for.

The vault reference is a parameter of the session. Your product is therefore managed at the level of the `agent` resource, while your users are managed at the level of the `session` resource.

In the Python SDK, a vault takes a `display_name` and, optionally, `metadata` that links it to your own user records:

```python
vault = client.beta.vaults.create(
    display_name="Alice",
    metadata={"external_user_id": "usr_abc123"},
)
print(vault.id)  # "vlt_01ABC..."
```

The call returns the full vault record. Its `type` is `"vault"`, and it also carries `id`, `display_name`, `metadata`, `created_at`, `updated_at` and `archived_at`.

Managed Agents, including vaults, is in beta under the header `managed-agents-2026-04-01`. The beta is offered on the Claude API, Claude Platform on AWS and Claude Models on Google Cloud (Anthropic managed). The feature is not eligible for zero data retention (ZDR), with one exception: self-hosted Managed Agents under Legacy ZDR. Sessions are stateful resources, and their transcripts remain until you delete them.